Two teammates, each with their own project, see "Unable to connect to repository" on the same afternoon and assume they share a problem. In Claude Code Projects (public beta), the text that accompanies that message decides the fix.

Hana's version adds "Claude couldn't reach GitHub to fetch your repository". She waits a moment, then asks Claude in the project conversation to start a new thread, the session that carries out a task, for the same work.

Ben's version adds "Claude couldn't access your repository or environment". Two conditions have to hold for him: his GitHub account needs push access to the repository, and the project's environment must still exist. He checks both in **Project settings > Environment** and then retries.